**Get External Storage with curl (Claude API, beta)**

Get External Storage retrieves one External Storage, a bucket in the organization's own cloud account that Anthropic writes inference data to. Against `api.anthropic.com`, the curl request puts the storage ID in the path, sends the version and beta headers, and passes the API key as a bearer token in the `Authorization` header:

```bash
curl https://api.anthropic.com/v1/organizations/external_storage/$EXTERNAL_STORAGE_ID \
    -H 'anthropic-version: 2026-10-21' \
    -H 'anthropic-beta: efs-2026-10-01' \
    -H "Authorization: Bearer $ANTHROPIC_API_KEY"
```